# Worked example: downgraded to User after enabling group mappings

Priya is an Admin of a Claude Console organization that uses just-in-time (JIT) provisioning, which creates accounts at first login for people assigned to the Anthropic application in the Identity Provider (IdP). She enables group mappings so that IdP groups determine roles, maps a group to Admin and another to Developer, and saves. She later finds that her role is User.

The cause is her own group membership. She was never assigned to a group mapped to Admin. In both Claude and Console, the person who configures group mappings is downgraded to User if they aren't in a group mapped to an Admin or Owner role.

She has two ways back.

**Through a colleague.** Priya contacts another Admin, who opens Settings > Members in Console and changes her role back to Admin. In a Claude organization, another Admin or Owner would make the change in Organization settings > Organization.

**Through the IdP.** Priya assigns herself to the group that maps to Admin. Because her organization uses JIT, she then logs out and logs back in, which is how any group-based role change takes effect under JIT.

Had the organization used SCIM directory sync, which propagates IdP changes without a login, the last step would differ. SCIM role changes arrive through a click on "Sync" or through the automatic sync cycle. Priya would ask another Admin or Owner to click "Sync" in the Organization and access settings, or she would wait for that cycle.